**Q: How do I log in as an org admin through the browser instead of pasting a key into my Python script?**

Use the `ant` CLI to get an OAuth token with the `org:admin` scope, which the Admin API for Claude Console organizations accepts:

```
ant auth login --profile admin --scope org:admin
```

The command opens a browser, asks you to pick the organization, and stores a refreshable token under `~/.config/anthropic/`. Only organization admins can create this token. The Anthropic Python SDK loads it when you construct the client with a profile:

```python
import anthropic

client = anthropic.Anthropic(profile="admin")
org = client.beta.organization.retrieve()
```

The `profile` value is the name you passed to `--profile`, so use the same name in both places. `client.beta.organization` needs `anthropic>=1.1.0`.